Seeing only the running and idle threads of a Claude Managed Agents (beta) session, instead of threads in all statuses, calls for a filter on the list request. Write the filter once per status that you want, as in `?statuses[]=running&statuses[]=idle`. The parameter that does this is `statuses[]`, and it is optional: when it is left out, no status is filtered away.